The account tie is the restriction in Claude's preserved thinking feature that limits where some thinking blocks (reasoning from earlier turns that your code sends back) can be used. It covers blocks written by Claude Fable 5.2, Claude Mythos 5.2, Claude Opus 5.6, Claude Sonnet 5.6, Claude Sonnet 5.5 and Claude Haiku 5.5. A block from one of these six works in the account that produced it and in accounts linked to that one, and nowhere else. Each platform has its own definition of what counts as your account.